**How to collect claude.ai project IDs with Export CSV**

This procedure gathers IDs for the project tag endpoints (beta), which attach tags to claude.ai projects. Export CSV is one of three sources for a classic project's ID or for IDs in bulk. The other two are the Claude Enterprise Analytics API and List projects in the Compliance API.

1. Confirm that your role can view spend by project. The export depends on it.
2. In claude.ai, open Organization settings and go to the spend by project or tag page at https://claude.ai/admin-settings/usage/projects.
3. Choose a period. The longest one available is the last 30 days.
4. Group the data by project.
5. Select Export CSV and take the values from the Project ID column.

**What the file contains.** Rows cover classic projects and projects in the new projects experience alike, provided that they had spend during the period you chose. A project with no spend in that window is not listed.

**Hidden names.** Any project that isn't open to your whole organization shows "Private project" where its name would be. If you planned to match rows to teams by project name, those rows won't give you a name to match on, and several of them can carry the same label.

**Upgraded projects.** An upgrade gives a classic project a successor in the new projects experience with a separate ID, and no field ties the two IDs together. The export is one place to find the upgraded project's ID. You can also copy it from the project's claude.ai URL: take the part that follows `/project/` and stop before any question mark.

**If a classic project's ID stays out of reach.** Ask someone with edit access to the project to tag it directly in claude.ai, which avoids the need for the ID.